**Q: My Python Agent SDK callback returned `PermissionResultAllow`, yet the tool call was denied with "updatedPermissions may hold at most 4096 updates, rules and directories in all." I only sent one `PermissionUpdate`, though it had thousands of rules. Why?**

The rules count toward the limit. When `updated_permissions` in a `PermissionResultAllow` holds more than 4,096 items, Claude Code treats the result as invalid and denies the tool call with a message that ends in the text you saw. Every `PermissionUpdate` is one item, and every entry in its `rules` or `directories` list is another. A single update with 4,096 rules adds up to 4,097 items and fails.

```python
def count_items(updates):
    return sum(1 + len(u.rules or []) + len(u.directories or []) for u in updates)
```

Return 4,096 items or fewer to avoid the denial.